**We've got an issue that could honestly be argued either of two ways, and our team is split on it. If I hand it to the brief-section-drafter skill, which way will Claude go?**

The skill tells Claude to leave that choice to a person. In Anthropic's claude-for-legal repository, the litigation-legal plugin's `brief-section-drafter` skill names deciding strategy as something it does not do. Its instruction reads: "If there are two ways to argue the issue, flag both and let the partner choose."

For your split team, that means Claude is directed to point out both approaches and not to settle on one by itself. The decision about which line of argument the brief takes belongs to the partner.